**ngrok plugin: stable URLs and shared domains**

The ngrok plugin's listing in the Claude marketplace names two requests about public addresses that a user can make to Claude. One is to "give a webhook or n8n workflow a stable free public URL." The other is to "route two services on one domain." The first concerns a single webhook or workflow that needs a public address that stays the same, while the second lets two services share a domain name.